Before Zoom can write Video SDK recordings into a customer's own bucket, several things must be in place. On the AWS side, the customer needs administrator access to an account and a private Amazon S3 bucket whose "Block all public access" setting is turned on. On the Zoom side, the Video SDK account must carry the Cloud Recording add-on plan; customers on a Universal Credit plan already have it. The Zoom plugin for Claude lists these as the requirements for BYOS, Zoom's Bring Your Own Storage feature.